**Q: If a pending command depends on an environment variable, is the value locked in at the moment I'm asked to confirm?**

It isn't. In a Claude Managed Agents (beta) session with async tools, where the agent calls tools from scripts, other calls can run while yours waits for confirmation. They can change the shell's environment variables, its working directory, and files.

Your confirmation covers the call's input and nothing more. Suppose the waiting command picks its deployment target from a variable. You approve the command text that you were shown, but another call may have set a different value in the meantime, and the command reads whatever is there when it runs. The same holds for a config file it opens or a directory it assumes it is in.